**Q: Can you give me a concrete case where reading several Slack messages together changes what Claude Tag does?**

Anthropic gave one in its August 13, 2026 update to Claude Tag, which adds Claude to Slack channels. Two engineers are chasing the same bug: Priya has a theory, Devon has the evidence, and neither message asks for anything. The old classifier judged each message alone and did nothing twice, which was correct for messages read one at a time. Reading them together, Claude sees an obvious piece of work. It opens a thread with the investigation already running and pulls both engineers in, with no @-mention. In doing so, Claude Tag stays within the boundaries of the permissions, tools and scope the customer has configured.